**`allowedPluginMarketplaces` and `artifactsDesignSystemPlugins`**

`allowedPluginMarketplaces` and `artifactsDesignSystemPlugins` set organization design systems (shared brand files for designs and slides) for Claude Desktop on third-party (3P) through MDM or a bootstrap server. The first key holds the marketplace entry, with `ref` set to a full 40-character commit. The second lists plugins as `plugin@marketplace`. In an MDM profile, each list is written as a string.

```json
{
  "allowedPluginMarketplaces": [
    {
      "source": "github",
      "repo": "acme/brands",
      "ref": "3f9c1a7be04d52816f0c9d3e8a7b64125de0f983",
      "credentialKind": "userGit"
    }
  ],
  "artifactsDesignSystemPlugins": [
    "acme-design-system@acme-brands"
  ]
}
```